**Q: I ran `openshell policy update` on one sandbox in the claude-quickstarts OpenShell demo. How soon does it apply, and will my next session pick it up too?**

A running NVIDIA OpenShell sandbox loads the change within about ten seconds. Adding `--wait` makes the command block until the sandbox has loaded it, but on a stopped sandbox `--wait` times out. The demo stops a sandbox when its worker exits; in that case add the rule, then send the session a message, which restarts the sandbox.

Your next session will not get the rule. An update belongs to the one sandbox you named, and it survives that sandbox's stop and start. The demo builds each new session's policy from `policy.yaml`, so a rule meant for every new session must be added to that file.